**When the last tool result already says what to do**

A test failure that points straight at a typo leaves a coding agent with an obvious next action, and repeatedly asking a stronger model about such short reactive work is unnecessary. Guidance helps most on the first consultation, while the approach is still open. Work spanning more than a few steps is different and gets at least two consultations, one ahead of choosing the approach and one ahead of announcing completion. These counts come from the suggested timing block for Claude's beta advisor tool, `advisor_20260301`.